An audiobook platform's developer assumes she needs two bots: one to gather text-to-speech news and another to file the results in Notion. She has begun sketching a handoff between them.

One Claude Managed Agent can list more than one toolset. Field monitor, the quickstart that searches for posts on a topic and publishes a weekly digest to Notion, is a single agent whose `agent.md` combines two entries in its `tools` list:

```yaml
tools:
  - type: agent_toolset_20260401
  - type: mcp_toolset
    mcp_server_name: notion
```

The first entry is `agent_toolset_20260401`, given by its `type` alone. The second is an `mcp_toolset` for the Notion MCP server, and its `mcp_server_name` matches the server declared as `notion` under `mcp_servers` in the same frontmatter. She can drop the handoff design and start from this one definition.